**I maintain our team's setup of the employment-legal plugin. I figured the `expansion-update` skill file would spell out the tracker schema and dependency rules itself. Isn't it all in there?**

It isn't. In the employment-legal plugin of Anthropic's claude-for-legal repository, the `expansion-update` skill describes the update workflow: reading a country's expansion tracker, collecting changes, flagging unblocked and overdue items, and writing the file back. The details behind that workflow are kept in a separate reference skill named `international-expansion`. That is where the detailed tracker schema, the item-status rules and the dependency logic live.

The `expansion-update` skill says to load `international-expansion` before doing substantive work. If you want to know how a tracker is structured, what rules govern an item's status or how items depend on one another, look in that reference skill.